A newly hired general counsel inherits a team that already uses the commercial-legal plugin from Anthropic's claude-for-legal repository. Before relying on its reviews, he wants to know what it has recorded about how the team works.

That record is the practice profile, a document written by the plugin's cold-start-interview skill. Its template has eleven sections: Who we are, Who's using this, Available integrations, Playbook, Escalation, House style, Outputs, Seed documents reviewed, Review preferences, NDA triage preferences, and Playbook monitor settings. Who we are includes a line called "The thing that hurts," which captures the team's pain point in the user's own words.

He can read all of it in `~/.claude/plugins/config/claude-for-legal/commercial-legal/CLAUDE.md`. The skill treats the profile as a document about the team, meant to be read and edited by the people it describes.